**Getting JSON from Claude that matches a schema**

Code that parses Claude's reply as JSON depends on the reply having the expected shape. A system prompt can describe a format, but an instruction there doesn't guarantee how the response starts. For a Messages API response that is guaranteed JSON and validated against a schema, the feature to use is structured outputs.